**Manually approve (Claude Cowork)**

**Manually approve** is one of the three approval modes in Claude Cowork, the settings that control when Claude asks before taking an action. With it selected, Claude asks you before using new tools or opening new sites. The picker shows it under the short label **Manual**. On accounts where **Chat** and **Cowork** are separate options, that picker is located below the message box.